Suppose a member of a Claude Console organization needs to start managing API keys and later leaves the team. The Claude Admin API covers both events from Python, using an access token exported as `ANTHROPIC_AUTH_TOKEN` while `ANTHROPIC_API_KEY` is unset. Granting the `developer` role, which permits playground use and API key management, is a call to `client.organization.users.update`. Offboarding is a call to `client.organization.users.remove`.

```python
client = anthropic.Anthropic()
user_id = "user_01WxYzAbCdEfGhJkMnPqRsTu"

user = client.organization.users.update(user_id, role="developer")
print(user.role)

removed_user = client.organization.users.remove(user_id)
print(removed_user.id)
```